**Score thresholds 6 and 8 for incoming mail**

An urgency score that never exceeds 10 decides how one TypeScript listener in the email-agent demo (`anthropics/claude-agent-sdk-demos`) treats each new email. Anything under 6 gets no notification. Scores of 6 and 7 lead to `priority: "normal"`. A score of 8 or more leads to `priority: "high"`, and only these messages are also starred. The listener using these thresholds lives in `smart-urgent-detector.ts` under the id `smart_urgent_detector`.

```typescript
export const config: ListenerConfig = {
  id: "smart_urgent_detector",
  name: "Smart Urgency Detection",
  description: "Uses multiple signals to detect urgent emails",
  enabled: true,
  event: "email_received"
};
```